"When is my next EMI due?" and "How much limit is left on my EMI Card?" are the kinds of questions a Bajaj Finance customer can bring to Claude, the first about an upcoming equated monthly instalment and the second about the remaining card limit. One step comes before asking them: the customer signs in securely with the mobile number registered to their account. This sign-in-then-ask sequence is how the Bajaj Finance connector in the Claude marketplace is used.